**Pressing and releasing the left button as separate steps**

Holding the left mouse button down and letting it go are separate actions in the beta Messages API's computer toolset. The press-and-hold happens at the current cursor position, and the Claude API reference calls that action `left_mouse_down`, with `BetaComputerLeftMouseDownInput` as its input. Letting go is described simply as "Release the left mouse button." That action is named `left_mouse_up` and takes `BetaComputerLeftMouseUpInput`.

```json
{
  "type": "tool_use",
  "id": "call_2",
  "input": {},
  "name": "left_mouse_up",
  "toolset_name": "computer"
}
```